Between three and five key messaging themes are noted for each competitor in a brief from Anthropic's Marketing plugin, alongside its main tagline or headline, core value proposition, tone and voice, and framing of the problem it solves. A separate part records the product category the competitor claims, the features it stresses, the differentiators it asserts and its pricing approach when that is public. Both checklists come from the competitive-brief skill.